Requests answered with 503 by the self-hosted Agent Proxy for Claude Code can trace back to a failing request hook. Running the hook on a sample request is the way to test it. The proxy's log records how the hook failed in a `reason` field, which holds `start`, `exit`, `response`, `timeout`, `busy`, `body`, `body_timeout`, `files`, or `canceled`. Search the log for the lines named `agent_proxy_hook_failed` to find that field.